`cacheScope` appears on cacheable results in the Model Context Protocol (MCP) 2026-07-28 schema, including `ReadResourceResult` and `ListResourceTemplatesResult`, which inherit it from `CacheableResult`. It indicates the intended scope of the cached response and accepts exactly two values, `"public"` and `"private"`. The distinction is analogous to HTTP `Cache-Control: public` versus `Cache-Control: private`.

```typescript
cacheScope: "public" | "private";
```